A vice president at an investment bank gets pitch deck feedback from three analysts, and each one writes it up differently: one sends a paragraph, another a spreadsheet, the third a list of margin notes. She wants one shape for reporting problems in a presentation and one agreed way to say how serious each problem is.

Anthropic's GitHub repository anthropics/financial-services has a file that defines both. The ib-check-deck skill, part of the Pitch Agent plugin, includes this reference file:

```
plugins/agent-plugins/pitch-agent/skills/ib-check-deck/references/report-format.md
```

The file holds two things. The first is a Markdown template for a "Deck Check Report" on a presentation. The second is a severity classification that sorts issues into three levels: Critical, Important and Minor. Her analysts can fill in the template for each deck and label every finding with one of those levels.